**The `user.define_outcome` event in Claude Managed Agents**

`user.define_outcome` is a Managed Agents (beta) event that defines an outcome for a session. Besides its `type`, it carries three fields: `description` states the result wanted, `rubric` supplies a rubric as text or as a file, and `max_iterations` sets the iteration limit. This example points to a rubric file and allows 5 iterations:

```json
{
  "type": "user.define_outcome",
  "description": "Build a DCF model for Costco in .xlsx",
  "rubric": { "type": "file", "file_id": "file_01..." },
  "max_iterations": 5
}
```